**Withdrawn shares and lost installation settings after a deletion**

When a member's Plugin is permanently removed in a Claude Enterprise organization, its shares are withdrawn and the member who owned it loses it as well. Removal of an organization-owned Plugin has a different consequence: the installation settings attached to it disappear too. Both outcomes follow from one Claude API request, `DELETE /v1/organizations/plugins/{plugin_id}`, which the Plugins API names Delete Plugin.